**Q: Our research bot keeps citing low-quality sites. Before I write my own result filter, does Claude Platform have something built in, and is it past beta?**

It does. Web domain restrictions control which hosts Claude's `web_search` and `web_fetch` tools can reach. With `allowed_domains`, a tool can reach only the hosts you list. With `blocked_domains`, it can never reach the hosts you list.

Two APIs support the feature, and its status depends on which one your bot uses. In the Messages API, the status is Available. In Managed Agents, it is in Beta and requires the `managed-agents-2026-04-01` beta header. Check your platform too: Microsoft Foundry and Claude Models on Google Cloud (Google managed) list the feature for the Messages API only.